**Q: Since the riv2025-long-horizon-coding-agent-demo guide encourages lots of logging, a quick `console.log('here')` is fine, right?**

No, that exact line is one of its bad examples. The Debugging Guide in Anthropic's archived `riv2025-long-horizon-coding-agent-demo` repository does say to use console logs liberally, but its console.log strategy favors descriptive logs with context: a bracketed component or function label followed by an object of relevant values.

```javascript
// GOOD: Descriptive with context
console.log('[VirtualFileSystem.writeFile] Starting:', {
  path: filePath,
  contentLength: content.length,
  mode: this.mode
});

// BAD: No context
console.log('here');
console.log(data);
```

The guide names five places for logs: function entry points for inputs, before conditionals for decision data, after transformations for results, before returns for outputs, and in catch blocks for errors.